**An Earnings Morning and a Quiet Morning under the morning-note Skill**

Anthropic's anthropics/financial-services repository includes a morning-note skill that guides Claude in drafting an analyst's morning meeting note. The same workflow handles a busy morning and an empty one, with different results.

**What is shared.** Both begin with Step 1, Overnight Developments, a scan of the analyst's covered companies under Earnings & Guidance, News & Events, and Market Context. The first category asks who reported overnight or pre-market, whether revenue, earnings per share (EPS) and key metrics beat or missed, and whether guidance was raised, lowered or maintained. Both mornings also call for time-stamped takes; at 6am, for instance, the note should warn that pre-market may change by the open.

**When a coverage company has reported.** Claude adds a quick reaction built on this table:

| Metric | Consensus | Actual | Beat/Miss |
|---|---|---|---|
| Revenue | | | |
| EPS | | | |
| [Key metric] | | | |
| Guidance | | | |

"Our Take" follows in 2-3 sentences, judging whether the numbers help or hurt the stock and whether they alter the thesis. "Action" then says whether to maintain, upgrade or downgrade the rating and whether to move the price target. If the report is the day's most important item, it fits the Top Call, the headline naming the one thing portfolio managers need to hear, backed by 2-3 sentences on why the development matters and a line on stock impact (price target, rating reiteration or change).

**When nothing material has happened.** The skill accepts "no news" as a valid morning note, and it offers the wording "nothing material overnight, maintaining positioning".

The repository stages every output for human sign-off.